A coverage spreadsheet for a campground-reservation assistant has a single green cell: "staff views are logged." The developer filled it in because one Claude API workspace has that logging on. A second workspace was added later, and part of the data is kept in storage that the company owns.

The logging is Access Transparency, which gives eligible customers an `anthropic_access` activity in the Compliance API Activity Feed for each human view of covered content by Anthropic personnel. Two gaps affect this setup. On Claude Platform (the Claude API), Access Transparency has no record for data in customer-owned storage. Separately, when it is on for only some workspaces, the other workspaces get no records.

The spreadsheet needs a row per workspace and a note on storage location. When Anthropic enables Access Transparency for the whole organization, every workspace is covered, though the customer-owned storage exclusion still applies.